**One agent, three toolsets: built-in tools, an MCP gateway and memory. I left `default_config` without a policy on all of them. They share a single default on Amazon Bedrock, correct?**

No, the default varies by toolset. In Claude Managed Agents on Amazon Bedrock (beta), a permission policy decides whether a tool call needs your approval, and a toolset receives a default only when its `default_config` sets none.

Your memory toolset gets `always_allow`, so the agent writes and deletes memories without approval. The agent toolset (the built-in tools) and the MCP toolset get `auto`, under which a call can run unapproved, wait for approval, or be denied. Where `auto` isn't available, those two get `always_ask` instead, and each call waits for you.

Read `default_config.permission_policy` in the create or update response to see which one applied.